**`amount: null` in Set Spend Limit**

Setting `amount` to `null` in the Claude API's beta Set Spend Limit method (`POST /v1/organizations/spend_limits`) records an explicit no-limit override. It covers only the scope and `period` named in that request. Each period resolves independently, so caps for other periods keep applying. Claude Console `organization` and `workspace` limits are an exception: they always carry an amount.

```json
{
  "amount": null,
  "scope": {"type": "user", "user_id": "user_01WxYzAbCdEfGhJkMnPqRsTu"},
  "period": "daily"
}
```